**`WithOptions` and `WithRawResponse` compared**

Two members of the Claude API client in the Anthropic C# SDK start with `With`, and both come up when HTTP headers are involved. They face opposite directions.

| | `WithOptions` | `WithRawResponse` |
|---|---|---|
| Headers involved | Outgoing request headers | Incoming response headers |
| Written as | A method call taking a lambda | A member between the client and the service |
| Result | A copy of the client | The HTTP response of a call |

**Outgoing.** `client.WithOptions(options => options with { ExtraHeaders = ... })` yields a second client that sends the given headers, while the original retains its own settings. It suits the case where a client already exists. For a brand-new client, the headers go in through the constructor as `new(new ClientOptions { ExtraHeaders = ... })`, with `Anthropic.Core` imported. The shorter `new AnthropicClient { ExtraHeaders = ... }` is rejected by the compiler.

**Incoming.** Inserting `WithRawResponse` after the client changes what the call returns. The parameters are the same `MessageCreateParams` as always:

```csharp
using var response = await client.WithRawResponse.Messages.Create(new MessageCreateParams
{
    Model = "claude-opus-5-6",
    MaxTokens = 1024,
    Messages = [new UserMessageParam { Content = "Hello" }],
});

if (response.TryGetHeaderValues("anthropic-ratelimit-requests-remaining", out var values))
{
    Console.WriteLine(string.Join(", ", values));
}
```

Note the `using var` on the declaration. Rate limit information arrives in headers whose names follow the pattern `anthropic-ratelimit-*`; the code looks one up by name, and `TryGetHeaderValues` places what it finds in `values`.

Asking "do I want to send a header or read one?" settles which of the two to type.